An in-house programmer at an architecture studio learns that the studio's meetings can have automatic recaps but that the option is switched off. He wants the Windows app to switch it on whenever the current user is able to.

For Zoom's Smart Summary, the Meeting SDK for Windows reports this state through `onSmartSummaryStateSupportedButDisabled`, which passes an `IMeetingEnableSmartSummaryHandler*`. The deciding check is `IsForRequest()`. When it returns false, the current user can enable the feature directly with `EnableSmartSummary()`. The example in the Zoom plugin, part of Anthropic's knowledge-work-plugins repository, treats a true value as a request from another user that the host should decide on, and it makes no call in that branch:

```cpp
void onSmartSummaryStateSupportedButDisabled(
    IMeetingEnableSmartSummaryHandler* handler) override 
{
    if (handler) {
        if (handler->IsForRequest()) {
            // This is a request from another user
            // Host should decide whether to enable
        } else {
            handler->EnableSmartSummary();
        }
    }
}
```